A spend limit on the Claude API is the maximum monthly cost for API usage. It is measured in cost over a month, which separates it from rate limits, which count requests and tokens per minute. Spend limits are set per usage tier, the level of limits on which an organization is automatically placed.